A QA lead reviews transcripts from his team's test-fixing agent and finds entries labeled as coming from the user that nobody typed, including raw `npm test` output and whole file contents.

These entries are normal in the Claude Agent SDK. A `UserMessage` is emitted after each tool execution, and it holds the tool result content that goes back to Claude for its next decision. When Claude calls `Bash` to run the tests, the SDK yields an `AssistantMessage` with the call, executes the command, and then yields a `UserMessage` with the output. The same type is also emitted for any user inputs that an application streams in while the loop is running.

His transcript viewer should therefore avoid labeling every `UserMessage` as human speech. In Python he detects it with `isinstance(message, UserMessage)`; in TypeScript its content blocks are at `message.message.content`.